Lawyers in private practice, from solo practitioners to small and large firms, handle many matters at once, and what is known about one must not leak into work on another. Keeping each client's or engagement's context apart calls for a matter workspace and some light file management around it. In Anthropic's claude-for-legal repository on GitHub, that thin layer is supplied for the ai-governance-legal plugin by a skill named matter-workspace.